The `/permissions` path under a role, `GET /v1/organizations/rbac_roles/{rbac_role_id}/permissions`, reports what a Claude Enterprise custom role allows. It is part of the Admin API and takes an Enterprise Admin API key with the `read:members` scope. The response holds `rbac_role_permission` rows, each with two parts. The `resource` says what the permission applies to: the organization's product features, a connector tool, a connector OAuth scope, one connector, or every connector. The `action` says what the role is granted on that resource.